**Connecting an MCP server through an enterprise IdP in the Inspector**

Routing a server's connection through an enterprise identity provider (IdP) instead of an interactive login takes two steps in the MCP Inspector web client. The IdP's details are entered once for the whole installation: its **Issuer**, the **IdP Client ID** and the **IdP Client Secret**. After that, every server that should use the IdP has to opt in through the enterprise-managed authorization option in its own OAuth Settings. The three shared fields sit under **Enterprise-Managed Authorization** in Client Settings, which opens from the header.